A developer wants an agent to take screenshots of a furniture store's checkout pages after each deploy. He types the browser's name in the shell, gets nothing, and assumes he must download one. In a Claude Managed Agents (beta) cloud sandbox, Chromium is installed; it simply isn't on `PATH`. It lives here:

```
/opt/pw-browsers/chromium
```

The browser is there for Playwright, the browser automation library, which is pre-installed for both Python and Node.js. Because the sandbox sets `PLAYWRIGHT_BROWSERS_PATH` to `/opt/pw-browsers`, those packages locate Chromium with no configuration from him or the agent. If the screenshot script is written in Python, it should run under `python3`, the default Python 3.11 interpreter, since the Playwright package is installed for that one. These details apply to `cloud` environments.